**Q: I came across something called Windsor.ai for Social Media in the Claude marketplace. What does it actually do?**

Windsor.ai for Social Media is a connector, listed in the Claude marketplace, for working with organic social content. It does two broad jobs: it analyzes that content and it posts it. Seven platforms are covered: Instagram, Facebook, TikTok, YouTube, LinkedIn, Threads and Google Business Profile. Beyond analysis and publishing, the connector replies to comments and to reviews, and it updates videos and listings. The available actions differ by platform. Replying to reviews, for example, is listed for Google Business Profile, while editing video titles and descriptions is listed for YouTube.